**manage-poptin-audiences**

`manage-poptin-audiences` is a skill in "Email Marketing & Pop Ups - Poptin", the Poptin plugin in the Claude marketplace. Through Poptin MCP, it creates, previews, updates and manages three kinds of things: Poptin segments, contact properties and subscription topics. The skill's description limits its scope with the instruction "Use for audience organization, not bulk contact import or campaign sending."